A real-estate assistant with a long system prompt now sends only the buyer's newest message each turn. The developer assumed that shorter requests meant caching was on, yet nothing is being cached.

Message threads (the Messages API beta that briefly keeps a conversation on the server) shrink requests, but prompt caching has to be requested. The optional top-level `cache_control` asks for it on each turn. With the Python SDK's thread helper, which adds the beta header:

```python
client = anthropic.Anthropic()

thread = client.beta.messages.thread(
    model="claude-opus-5-6",
    max_tokens=1024,
    cache_control={"type": "ephemeral"},
    system="You help buyers compare listings.",
)
```

If the field is omitted, later turns still carry only new messages, but nothing is cached unless the developer places cache breakpoints by hand. Caching also begins only once the full conversation, together with `system` and `tools`, reaches the minimum cacheable length.